**I only have time for the ending of Anthropic's financial services guide to building autonomous AI agents. Does it argue that a firm needs more than Claude and AWS to build agents?**

No, it argues the opposite. Chapter 08, titled "Getting started," closes the guide by recapping what earlier chapters showed: teams using AI agents to solve real problems in three ways, namely automating painful workflows, delighting customers and staying ahead of compliance requirements. Anthropic then claims that Claude's intelligence combined with AWS's infrastructure "gives you everything needed to join them," meaning that financial services teams reading the guide can do what those teams did. That sufficiency is Anthropic's own claim, made in the guide's closing chapter.